A product manager is about to hand in her old work laptop and asks IT where her months of Claude conversations are kept. At her previous job, they were tied to her account.

The answer depends on the deployment. Standard Claude Desktop identifies each user by an Anthropic account and stores conversations on Anthropic's backend.

Her current employer runs Claude Desktop on third-party (3P), the deployment mode that routes inference through a provider the organization configures. In this mode, conversations are stored on the local disk of the user's machine, which in her case is the laptop she is returning. For SSH remote sessions, in which Claude Code runs on a remote host, that host stores conversation content too. Identity also works differently: Claude Desktop on 3P uses a random device identifier, plus an account where the deployment uses one.